Claude Approvals, the Claude Ship agent that applies a team's written approval policy to pull requests, starts when a policy file is merged to the repository's default branch. An Owner can turn it off. Anthropic announced the agent in public beta on November 23, 2026, for GitHub repositories on Team and Enterprise plans.